**Half-right answers in the Claude Cookbook RAG evaluation**

Supplying one of two requested items was not enough to pass the end-to-end evaluation in Anthropic's Claude Cookbook guide on retrieval augmented generation (RAG), published July 2, 2024. Giving a single date where two were asked for drew a false verdict, and so did identifying just one of two delta types. Contradiction was the other route to failure: an answer stating that some example code did not evaluate tone or style was rejected partly because the reference described evaluating exactly that. These verdicts in the recorded run came from Claude 3.5 Sonnet, acting as judge.